**Retiring a Claude workspace for good**

Retiring a team or test workspace in a Claude Console organization can't be undone, and all API keys that belong to it are revoked in the process. A cleanup script should therefore confirm that it holds the intended workspace by checking the name first. The Admin API operation is archiving, which the `anthropic` Python SDK (1.1.0+) exposes as `workspaces.archive` under `client.beta.organization`.

```python
if workspace.name == "research-20260826-180659":
    client.beta.organization.workspaces.archive(workspace.id)
```